**We're done with our Enterprise Frontier Safeguards bucket. Is there an order of steps for shutting Anthropic out, or do I just remove the IAM roles by hand?**

There is an order, and it has two steps. First read "Stop using your bucket" in Anthropic's documentation. Then delete the CloudFormation stack that set up the Amazon S3 bucket for Enterprise Frontier Safeguards (EFS). Deleting the stack is how Anthropic's access ends.

Don't mistake that for a data cleanup. Four things outlive the stack: the bucket, its bucket policy, its lifecycle rules and the KMS key that encrypts it. Retained data also stays in the bucket until you delete it yourself, so if you want it gone, plan that as a separate task.